Support agents at a brewing-equipment maker use a Claude API assistant whose requests open with the same system prompt and tool definitions, followed by a customer's message. A developer wants to know the most that reusing the repeated opening could save, and has multiplied all input spend by a discount he remembers from another project.

Both halves of that calculation need fixing. To size the prompt-caching ceiling:

1. Take the measured `uncached_input_tokens`.
2. Read the code to see how much of it is shared and byte-stable across requests. That portion is the would-be cached prefix; the customer messages are excluded.
3. Reprice the spend on that prefix at the cache-read rate of the model in use.

The cache-read rate is a fraction of the base input price, and the fraction differs by model. He should take it from the Pricing page for the exact model the assistant runs.